**How `--capacity` changes the checkout**

`--capacity` decides how a runner in a Claude Code self-hosted environment (public beta on Team and Enterprise plans) prepares a repository for a cloud session. At `--capacity 1`, the checkout sits directly under `--base-dir`. With no `checkout` hook, the runner fetches the requested ref into its canonical clone, detaches `HEAD` and resets hard to that ref, a step that is near-instant when little has changed. Above `1`, the runner fetches into the same clone and then checks out a separate worktree for each session. In that mode, a clone you supplied in advance saves the download but not the checkout.